A draft pull request may already be open when a person returns to a finished background session in Claude Code's research-preview agent view. The session did not stop to ask: it committed its work, pushed only its own isolated branch (never `main` or `master`), and opened the draft. The condition was that the session had isolated its work in a worktree. This finishing behavior began in Claude Code v2.1.198.